Markifact's Google Search Console MCP is described in the Claude marketplace listing for the plugin Google Search Console by Markifact. According to that listing, the MCP does three kinds of work. It pulls queries, pages, clicks and positions, including AI Overviews and AI Mode results. It inspects URLs for indexing issues, and it manages sitemaps. The listing also states that every change waits for the user's approval.